Claude Sonnet 4, Claude Opus 4 and Claude Opus 4.1 are retired, except on Claude Models on Google Cloud (Google managed); Claude Opus 4.1 is also excepted on Bedrock. For all three, the tool use system prompt, which the Claude API includes automatically when `tools` is used, is 313 tokens with `tool_choice` set to `auto` or `none` and 315 tokens with `any` or `tool`. The counts assume at least one tool and exclude tool definitions, `tool_use` blocks and `tool_result` blocks.